**How Claude Code stores MCP server definitions**

The Model Context Protocol (MCP) lets Claude Code use tools beyond its built-in set, supplied by programs called MCP servers. Running `claude mcp add` records a server's details in a configuration file. The `--scope` flag decides who can use the server and where it is active. There are three scopes, and they are stored in two files.

| Scope | Stored in | Who gets it |
| :- | :- | :- |
| `local` (default) | `~/.claude.json`, under the current project's entry | You, in this project only |
| `user` | `~/.claude.json`, under the top-level `mcpServers` key | You, in every project |
| `project` | `.mcp.json` in the project root | Everyone who clones the project |

The two private scopes share one file and differ in where the entry sits inside it. The shared scope has its own file in the project. Editing either file by hand is not required, but knowing the locations is useful when debugging a configuration or deciding what goes into version control.

The path `~/.claude.json` changes in two cases. On Windows the file is `%USERPROFILE%\.claude.json`, which typically resolves to `C:\Users\YourName\.claude.json`. When the `CLAUDE_CONFIG_DIR` variable is set in your shell, the file is the `.claude.json` inside that directory.

The command itself does not vary by shell: `claude mcp add` behaves identically everywhere, PowerShell and Command Prompt included. It runs in the terminal, outside a conversation. Once a `claude` session is open, the `/mcp` command is the way to check and manage servers that were already added.